**Keyword-based and embedding-based search for `search_tools` in MCP**

Keyword-based and embedding-based search are two strategies that a Model Context Protocol (MCP) host can put behind `search_tools`, the meta-tool the model calls to find tools during progressive discovery. The keyword-based strategy uses keyword matching such as BM25 or regex. It is simple and effective, particularly when tool names and descriptions are descriptive. The embedding-based strategy uses vector-similarity retrieval over tool descriptions, and it handles synonyms and semantic matching better.